# Design note: rolling out spinner tips and spell checking for Claude Code

**Goal.** Show company tips in the Claude Code spinner (the line that rotates tips while Claude works) under a company prefix, and enable prompt spell checking.

**Where the tips live.** `spinnerTipsOverride` is valid in any settings file, but the files differ in power. Tip objects, `tipsFile`, `label`, and `excludeDefault` are honored from managed settings, the `--settings` flag, and user settings. Project and local settings supply plain strings only. That restriction, along with tip objects, `tipsFile`, and `label`, requires v2.1.247 or later. We therefore use managed settings.

**Inline or file.** `tipsFile` takes an absolute or `~/` path to a local JSON file of up to 256 KB, containing an array of tip entries or an object with a `tips` array. Server-managed settings can't set it. With that channel we deploy inline `tips`; the path works in an on-disk `managed-settings.json`. The file is read once per process, so changes arrive at the next start.

**Prefix.** Our `label` must fit in 40 characters. It replaces the default `Tip` on user, `--settings`, and managed tips, while repository tips from project and local settings keep `Tip`.

**Coexistence.** If developers also set the key, Claude Code shows tips from every file. Each of `tipsFile`, `label`, and `excludeDefault` is resolved separately, from the highest-precedence source among managed, `--settings`, and user that sets it.

**Contrast with `spellcheck`.** This key, which underlines misspellings in the prompt input, has user or managed scope. The block from the highest tier that sets it applies as a whole, so we write every field we want into one block.